Before searching for savings, the makers of a math-tutoring app left the frontier Claude tier out of their grid of model tiers and effort levels because it looked too expensive. Now the top tier in the grid has failed at low effort, and its passing cells cost nearly what the frontier tier would.

This is the extension trigger, the one upward move in an eval-driven cost search. The excluded frontier tier sits above the grid as the extension. When the top row's low cell fails and that row's passing cells price near the extension tier, probe the extension's low-effort cell before stopping.

The trigger is also the only recovery path for a tier wrongly excluded by the cost-plausibility screen, the up-front check of which tiers belong in the grid. Project that cell effort-matched: its token prices times a token profile measured at low effort.